A `400` from `POST /v1/user_profiles/{id}` while marking a customer as eligible for zero data retention (ZDR) on the Claude API points to one of four causes. The `platform-efs-attestation-2026-11-05` beta header may be missing. The `elst_` ID, which identifies a version of Anthropic's eligibility list, may be unpublished or retired. Your organization may not have access to the list. You may also have sent `{"type": "policy"}` when your organization has to name a list version.